Sofia, counsel for an online bookshop, is cataloguing a customer support bot and a spell-checker. Neither seems banned or high risk, and she wonders where ordinary tools like these end up.

The `/ai-inventory` skill in the ai-governance-legal plugin of anthropics/claude-for-legal reaches the lighter EU AI Act tiers after checking Article 5 prohibitions, Annex III high-risk areas and general-purpose AI. Its limited-risk tier holds chatbots that interact with natural persons, deepfakes, and emotion recognition and biometric categorization systems outside Article 5 scope. Transparency obligations apply to this tier, recorded as `limited`.

Anything that matches none of the earlier categories is minimal risk, recorded as `minimal`. Under that scheme the support bot, as a chatbot talking to customers, fits the limited tier, and a tool that matches nothing else falls to minimal.